**A setting that can't be switched off after workspace creation**

Once a platform creates a workspace for one of its customers with Enterprise Frontier Safeguards (EFS) on Claude Platform, one feature is enabled there permanently. Because there is no turning it off afterward, the time to weigh it is before creation, together with the EFS rule against protected health information. The feature in question is Access Transparency.